# Design note: split domains and provisioning modes

**Scope.** Split domains let one verified domain of a Claude parent organization sign in through more than one identity provider (an SSO application, with SCIM provisioning if directory sync is used), and let admins choose who sees each one on the sign-in page. They are in beta for parent organizations enrolled in centralized management, on Enterprise plans and Claude Platform.

**What splitting does not do.** A split changes sign-in only. A design shouldn't count on it to separate data or to determine which child organization someone lands in. Routing is edited on the **Domains** page through the pencil icon in the **SSO sign-in at** column, where an admin selects the identity providers to use, clears the ones to drop and selects "Save". Roles are handled separately, by mapping the identity provider's groups to roles under **User provisioning** in each child organization's admin settings.

**Constraint before the split.** Organizations under the parent provision users through SCIM directory sync, invite-only provisioning (admins add users by invitation) or just-in-time (JIT) provisioning. Every one of them has to be on SCIM directory sync or invite-only first, because a single organization on JIT prevents a domain from getting a second identity provider. Microsoft Login being on for the domain has the same blocking effect.

**Constraint after the split.** The restriction continues for as long as a domain has more than one identity provider. An existing organization can't switch to JIT during that time, and an organization with JIT on can't join the parent.

**Items for the account team.** Two matters go to the account team: turning off Microsoft Login, and any discussion of split domains combined with JIT provisioning.